A team that adds client-side fallback middleware to an existing Claude client may find that some requests now fail locally and never reach the API. Those requests already ask for fallback through the `fallbacks` parameter, which does the same job as the beta Claude Platform middleware, so the SDK stops them with an error. There are two ways out: delete `fallbacks` from those requests, or route them through a separate client without the middleware.